A second-shift operator is sure a surface finish is wrong, but nobody can find a drawing note, spec or contract clause that says what the finish should be. His supervisor wants the paperwork finished anyway and suggests writing down the value everyone remembers.

In Anthropic's Claude for Manufacturing plugin, the `ncr-writeup` skill covers this case. When the requirement cannot be located, it tells Claude to flag the nonconformance report (NCR) as blocking and say what was searched. Claude is never to assert a requirement. The reason is that the requirement citation is the field the whole chain gates on, so the skill treats blocking here as "a normal, correct outcome." It directs Claude to read `reference/requirement-citation.md` for this step. The supervisor would get a blocked report that lists what was searched, with no remembered value filled in.